**Q: I came across the title "Working at the frontier: How Thomson Reuters builds AI for high-stakes professional work." What is it, and what's the gist?**

It is an article Anthropic published, dated July 8, 2026, built around Joel Hron, the CTO of Thomson Reuters. Hron has spent years putting AI inside products that lawyers and accountants trust, and the piece lays out why he considers Claude Fable 5 a critical evolution in what is possible with AI for knowledge work. That assessment is Hron's view as the article presents it. The products listed for the story are Claude Platform, Claude Enterprise and Claude Code.